**Q: Which teams does the employment-legal plugin's international-expansion skill bring in, and by when?**

Anthropic's international-expansion skill names four functions, and each has its own trigger. Tax counsel is always required before the first hire. Finance/Payroll is required before the first paycheck. HR/Total Rewards is required before an offer is made. Outside counsel carries the label "required — do not skip." The first three triggers are tied to different milestones of a foreign hire, so they fall due at different moments: the offer, the hire and the first pay run. For each of the four functions, the skill has Claude state what the function needs to do and draft the questions legal should ask it.